After her IT team changed a research server's settings, Mei returns to an SSH remote session in Claude Desktop and is asked `Continue without your organization’s launcher?` She is tempted to click through and sort it out later.

That choice can't be treated as temporary. In Claude Desktop 18.57950.1 or later, this card appears when the host's managed settings named the launcher that started the session and now name none, while `claudeCodeProcessWrapperEnabled` is on. It replaces the card "This session needs your organization's launcher" in that situation.

If Mei selects **Continue without launcher**, the session permanently moves to the AWS or Google sign-in on the host, and it runs outside any sandbox that the launcher set up. Since she wants to keep that sandbox, she asks IT whether removing the launcher was intended before she selects anything.